**Setting the first-byte deadline for streaming requests in Claude Code**

A streaming request in Claude Code can have a deadline for the arrival of the very first byte of its response. To choose that deadline yourself, run v2.1.242 or later and provide a value in milliseconds through `CLAUDE_STREAM_FIRST_BYTE_TIMEOUT_MS`. No value is set by default. This example sets a deadline of one minute:

```bash
export CLAUDE_STREAM_FIRST_BYTE_TIMEOUT_MS=60000
```